The redirect URI hostname is a value that authorization servers MUST clearly display during authorization when they implement Client ID Metadata Documents under Model Context Protocol (MCP) authorization, version 2026-07-28. The reason is that these metadata documents cannot prevent `localhost` URL impersonation on their own. Among the `localhost` measures, this is the mandatory one: additional warnings for `localhost`-only redirect URIs are a SHOULD, and additional attestation mechanisms are a MAY.